An exact copy does not count, but any other copying from or adapting of a work, in whole or part, that needs copyright permission does: this is what the GNU General Public License version 3 means by to "modify". The result is a "modified version" of, or a work "based on", the earlier one. One term spans both the unmodified Program (the copyrightable work placed under the license) and works based on it, and that term is "covered work".